Consider an agent that has tools available and whose author also wants to supply the words that Claude's answer starts with. The Claude API made that combination possible on January 15, 2025. Supplying the start of the answer is called prefilling Claude's response, and the January 15 update permitted it when using tools.